**What options appear in the decision tree at the end of a legal-clinic `status` summary, and are they fixed?**

The next-steps decision tree, the set of options that closes the output of the `status` skill in Anthropic's legal-clinic plugin (claude-for-legal repository), has five default branches: draft the X, escalate, get more facts, watch and wait, and something else. They are not fixed. The skill calls the five defaults "a starting point, not a lock-in", and it instructs Claude to customize the options to the summary that it has just produced. The choice among the branches is left to the lawyer.